# Briefing: integrations in the Commercial Counsel plugin

**Subject.** This briefing covers what the Commercial Counsel plugin (`commercial-legal`), part of Anthropic's claude-for-legal repository on GitHub, connects to and what each connection changes.

**First priority: a research tool.** The plugin's README tells users to connect a research tool, such as CourtListener, before anything else, because the citation guardrails depend on it. With no research tool in place, two things happen. Every citation is tagged `[verify]`, and the reviewer note that sits above each deliverable records that sources weren't verified. The skills still work either way. The effect of a research tool is to shift verification work off the user's plate.

**What ships in the box.** Four connectors come configured in the plugin's `.mcp.json` file:

| Connector | What it is for |
|---|---|
| Ironclad | Contract lifecycle management |
| DocuSign | Signature status and envelope tracking |
| Slack | Searching messages, reading channels, finding discussions |
| Google Drive | Searching, reading and fetching documents |

**What a CLM connection adds.** CLM stands for contract lifecycle management. Once such a system is connected, reviews check for prior agreements with the same counterparty. The plugin can also bulk-load the renewal register, its record of cancel-by deadlines, and it can create records with review memos attached.

**What a DocuSign connection adds.** Connecting DocuSign lets the plugin track signature status and route envelopes in approver order.